**If I delete the permission filter from my Claude Managed Agents tool branch, do the paused calls get unstuck?**

Keep the filter and add a separate branch. A loop that follows dynamic workflow runs in Claude Managed Agents (beta) runs only custom tool calls that are already allowed. Python does it with a match guard:

```python
case "agent.custom_tool_use" if event.evaluated_permission == "allow":
```

TypeScript exits the case early:

```typescript
if (event.evaluated_permission !== "allow") break;
```

In both languages, a call paused for confirmation (`evaluated_permission` of `ask`, from `always_ask` or from `auto` with no determination) waits indefinitely until something answers it. The extra branch answers each `agent.tool_use`, `agent.mcp_tool_use` or `agent.custom_tool_use` marked `ask`. It should deny when nobody is attending, and it must never allow every call, because that turns `always_ask` into always allow.